The **Usage** tab of a published plugin, in the developer portal for Anthropic's directory (claude.ai/directory/manage), reports installs, versions, how often each skill and MCP server runs, and error rates. A listed MCP connector has a dashboard instead, which covers server health and usage by tool. The plugin's **Usage** tab doesn't break out server health or per-tool usage.